The old package is gone from a Windows PC in a mining company's isolated site office, `Get-AppxPackage -AllUsers -Name Claude` lists nothing, and for now nobody on the machine has Claude. The site technician wants the app back without delay.

The offline package of Claude Desktop on third-party (3P), an `.msix` already copied to the device, gets provisioned right after the removal of the standard package. From the system account, the technician can use Anthropic's Intune script:

```powershell
Install-Claude.ps1 -MsixPath <path to offline .msix>
```

From an elevated session, this command does the job:

```powershell
Add-AppxProvisionedPackage -Online -PackagePath <path to offline .msix> -SkipLicense
```

Until provisioning succeeds, nobody signs in to Windows, signs out, or restarts the PC. Users receive the app after their next Windows sign-in.